**Design note: one thinking setting across three Claude integrations**

Our service reaches Claude through the Claude API's Messages endpoint, through the OpenAI SDK compatibility layer, and through Claude Managed Agents. The proposal was to share this fragment among all three:

```json
{
  "thinking": { "type": "adaptive" }
}
```

The value asks for adaptive thinking, in which Claude determines whether and how much to think. We rejected the shared setting for the reasons below.

*Messages endpoint.* The fragment works on models that support adaptive thinking, such as Claude Opus 5.6 and Claude Sonnet 5.5. It stays in this integration.

*OpenAI SDK compatibility.* That layer answers `"adaptive"` with a 400 error, so sharing the fragment would break these calls. This integration must not send that value.

*Managed Agents.* The fragment has no place in an agent, since the platform owns the thinking configuration. What an agent gets follows from its model. An agent on Claude Opus 5.6 thinks adaptively without being asked. An agent on a Claude 4.5 model, such as Claude Opus 4.5 or Claude Haiku 4.5, uses extended thinking, where Claude works within a token budget. Managed Agents fixes that budget, so we won't offer a budget control for these agents in our settings screen.

*User interface.* The session view had a planned area for reasoning text fed by `agent.thinking`. That event reports progress only and comes without thinking text, so the area becomes an activity indicator.